Reaching Claude through a cloud platform changes who makes two setup decisions: the platform sets both the organization that holds per-customer records and the way their IDs travel on requests. Look into both ahead of creating anything. In general, those records, called user profiles, are created in whichever organization serves your end customers, and calls you make for yourself don't need one. Your account team at Anthropic can tell you if your own usage needs a separate organization; without an account team, ask Anthropic support.